The `regulatory-legal` plugin, part of Anthropic's `claude-for-legal` GitHub repository, maintains four things for its user. The first is a practice profile, which holds the watchlist of regulators, the materiality thresholds and the feed cadence. The other three are a gap tracker, a policy diff archive and a comment-period calendar. During setup, the plugin's cold-start-interview skill has Claude describe all four to the user once the user has chosen between the quick and the full interview.